**My tech lead wants concrete reasons to let Claude loop over our tool in code instead of calling it once per item. What do we gain?**

Batch processing with loops, a pattern of programmatic tool calling on the Claude API, brings three gains. Take a revenue query run once for each of five regions:

- **Model round trips:** these fall from N, one per region, to 1.
- **Large result sets:** the code processes them before anything returns to Claude.
- **Tokens:** only the aggregated conclusion, such as the top region, comes back instead of the raw rows.

Your client still runs the tool and returns results whenever the API pauses. The pattern requires the code execution tool at version `code_execution_20260120` or later and a supported model such as `claude-opus-5-6`; Claude Haiku 4.5 isn't one.